**Do I have to ask for the content explicitly?**

*I assumed memory endpoints on Bedrock always leave out the text unless you request it. Is that true when I retrieve a single version?*

That assumption holds for some operations but not for retrieval. The beta Claude API on Amazon Bedrock has an optional query parameter called `view`, of type `BetaManagedAgentsMemoryView`, which decides whether a `memory` or `memory_version` in the response includes its `content`. Its default depends on the kind of operation:

- Retrieve operations default to `full`.
- List, create, and update operations default to `basic`.

Retrieve a Memory Version is a retrieve operation, so omitting `view` gives you `full`. One exception affects what you get back: a redacted version is returned with `content` set to `null`.